**Q: `print(message)` on a `ClaudeSDKClient` response dumps whole objects. How do I show just what Claude said? (Python Agent SDK)**

Filter twice, first by message type and then by block type. Import `AssistantMessage` and `TextBlock` from `claude_agent_sdk`. In the `receive_response()` loop, keep only messages where `isinstance(message, AssistantMessage)` is true. Then walk through `message.content` with `for block in message.content`, and print `block.text` for each block that passes `isinstance(block, TextBlock)`.

```python
import asyncio
from claude_agent_sdk import ClaudeSDKClient, AssistantMessage, TextBlock


async def main():
    async with ClaudeSDKClient() as client:
        await client.query("What's the capital of France?")
        async for message in client.receive_response():
            if isinstance(message, AssistantMessage):
                for block in message.content:
                    if isinstance(block, TextBlock):
                        print(f"Claude: {block.text}")


asyncio.run(main())
```

Other messages in the stream, such as the closing `ResultMessage`, fail the first check and are skipped. Let the loop run to its end instead of using `break`, which can cause asyncio cleanup issues.